`runner.feed_messages` adds messages to the Ruby SDK's tool runner, a beta Claude API helper, and its location determines whether it takes over message history. A takeover means the runner skips appending that turn's assistant message and tool results. Inside an `each_message` or `each_streaming` block the call takes over, as does reassigning `runner.params[:messages]` there. Between `next_message` calls it merely injects a follow-up.

```ruby
runner.next_message
runner.feed_messages({role: "user", content: "Also check Denver."}) # no takeover
runner.run_until_finished
```